Marco reinstalled his Claude Managed Agents sandbox release on GKE after the `v1alpha1` Agent Sandbox API disappeared early. Sessions work again, yet he sees more disks in the namespace than he has sandboxes.

The recovery reinstall of the `cma-sandboxes` chart leaves one job open. Objects that existing sandboxes own still point at the old API version, and Kubernetes then leaves a volume or a Secret behind when it deletes the sandbox. This loop repoints them:

```sh
for object in $(kubectl -n cma get pvc,secrets,pods,services -o jsonpath='{range .items[?(@.metadata.ownerReferences[0].apiVersion=="agents.x-k8s.io/v1alpha1")]}{.kind}/{.metadata.name} {end}'); do
  kubectl -n cma patch "$object" --type=json -p '[{"op":"replace","path":"/metadata/ownerReferences/0/apiVersion","value":"agents.x-k8s.io/v1beta1"}]'
done
```

A volume whose sandbox was deleted before the patch stays until Marco deletes it himself. He finds such volumes by comparing `kubectl -n cma get pvc` with `kubectl -n cma get sandboxes`.